The `tres-erp-rule-suggestions` skill in the TRES Finance plugin converts wallet and tag conditions from `rules.json` into `upsertRule` filters by two different methods. `conditions.wallets` becomes `filters.wallets`, and each wallet is enriched with `id`, `address` and `parentPlatform` looked up in `erp.wallets`. `conditions.tags` becomes `filters.tags`, which is reformatted so that every tag is an object carrying the tag in both `id` and `name`:

```json
[{"id": "TAG", "name": "TAG"}]
```